Removing the containers does not finish the host's part in removing a Claude Enterprise MCP tunnel on Docker Compose. The host's schedule may still hold a daily renewal for the install, which you remove when stopping the stack. The credentials also remain until the last step deletes them. That deletion names `data/` by its full path so no same-named directory is hit: `sudo rm -r /path/to/mcp-tunnel/data`.